**`max_uses`, `citations`, and `cache_control` on the Managed Agents toolset**

`max_uses`, `citations`, and `cache_control` cannot be set for the web tools on the agent toolset of Claude Managed Agents (beta). Their absence is one of the ways Managed Agents differs from the Messages API server tools. The toolset's web entries do accept `allowed_domains` and `blocked_domains` for both `web_search` and `web_fetch`, plus `max_content_tokens` for `web_fetch` and `user_location` for `web_search`.